On his last project, Oluwaseun lost days because the browser sent one field name while the server expected another. Planning a new app, he wants to prevent a repeat. `BUILD_PLAN_TEMPLATE.md` in the archived repository anthropics/riv2025-long-horizon-coding-agent-demo calls `api_contract` "the most important section for preventing contract mismatches." It defines the types and schemas that both frontend and backend use.

Four things belong in it: the directory structure of the `shared/` package, schema definitions for each entity (fields, types, validation rules), request and response types for each API endpoint, and a route map giving method, path, request type and response type. The template's example structure is:

```
shared/
  src/
    schemas/
      project.ts    - ProjectSchema, CreateProjectRequest, etc.
      issue.ts      - IssueSchema, CreateIssueRequest, etc.
    types.ts        - Re-exports all types
    index.ts        - Package entry point
```